# Code review: saving a session workspace under Docker Compose

A teammate is restoring a database backup of self-hosted Claude Managed Agents on Docker Compose and submits this draft for saving one session's `/workspace` files:

```bash
docker run --rm --pull never --user 0 --entrypoint tar \
  --mount "type=volume,source=$project-ws-$session,target=/workspace" \
  "$project-sandbox" -C /workspace -cf - . > "workspace-$session.tar"
tar -xf "workspace-$session.tar"
git status
```

**Comment 1: set the variables from the volume name.** Workspace volumes follow the pattern `<project>-ws-<session-id>`, so both values can be read from the name. `docker volume ls --filter label=cma-server.workspace=true` lists the volumes. `docker volume inspect <name>` shows a creation time, which matters because a restore endangers sessions created since the backup.

**Comment 2: confirm that the volume exists.** Put `docker volume inspect` first and join it with `&&`, so that the copy runs only when the inspection succeeds.

**Comment 3: mount it read-only.** Add `readonly` to the mount options.

**Comment 4: remove the last two lines.** An agent produced these files, so they are untrusted. The draft extracts them into the current directory and runs `git` there. List the archive first, unpack it only in an empty directory, and keep `git` out of that directory. That includes `git` started by an editor or a shell prompt.

The revised version:

```bash
project=<project>
session=<session-id>
docker volume inspect "$project-ws-$session" >/dev/null &&
docker run --rm --pull never --user 0 --entrypoint tar \
  --mount "type=volume,source=$project-ws-$session,target=/workspace,readonly" \
  "$project-sandbox" -C /workspace -cf - . > "workspace-$session.tar"
tar -tf "workspace-$session.tar"
```